**Q: I've administered our Salesforce org for years. My assumption is that hooking it up to Claude means our permission rules get bypassed. Is that how it works?**

Not according to the Salesforce connector's listing in the Claude marketplace. The listing says that the Salesforce MCP Server, its name for the connector, lets teams "securely access Customer 360 data and Salesforce capabilities without leaving the chat," and that it does so "while honoring Salesforce security, permissions, and governance." The claim has two parts. People stay in the chat while reaching both Customer 360 data and Salesforce capabilities, and that access respects three things on the Salesforce side: security, permissions and governance.